The head of a research services group manages people who work with documents and data all day, and none of them write software. She wants evidence that an AI tool can help such staff automate anything. Anthropic's guide "Deploying Claude across your organization" reports one case. Thomson Reuters piloted Claude Cowork with Claude Enterprise across teams that don't typically build software. The pattern Thomson Reuters saw was non-developers moving further into automation and light prototyping, using the documents and data they already worked with every day. The case appears alongside the guide's five-level maturity model under the heading "Moving judgment up the stack." It describes a pilot at one company, but the participants resemble her staff: they were not developers, and they used their everyday materials.